The plan brief in the siege skill of the math-proof plugin lists the files the judge sub-agent works from in round r, all inside the run directory `DIR`. They are `problem.md` (the problem), `notes.md` (the judge's running notes), `summary.md` (the previous round's summary, absent in round 1), `ledger.md` (the claims ledger, absent or empty until something is recorded) and `index.md`. The previous round's results are the `round{r-1}_q*.answer.md` files whose index line gives the status "answered", plus any `extra_q*.answer.md` files that exist.